**Getting a new prompt to many workers at once**

Ola runs a fleet of background workers that each summarize warehouse incident notes with the same instructions. Whenever the wording improves, every worker has to be rebuilt and released, and a reviewer reads through a code diff.

Claude Managed Agents stores the system prompt on the server as numbered, immutable versions of one agent. If Ola's workers read a version number from config and pass it when creating sessions, as `agent={"type": "agent", "id": AGENT_ID, "version": version}` in the Python SDK, promoting a prompt means updating that config value rather than production code. Reviewers approve a version number instead of a code diff, and the change is picked up across all runners.

Skipping the deploy carries the same tradeoff as feature flags or any other config managed through an API: `agents.update` has no built-in approval workflow, and unpinned callers get a new prompt on their next session.